An engineer at a freight-tracking company is rebuilding the Kubernetes deployment of a self-hosted Claude Managed Agents server. A cleanup script is about to regenerate every secret with fresh random values, and she wonders whether the logins saved in the database will survive.

They won't if the script replaces the only copy of `store.credentials_encryption_key`. The server uses this key, 32 random bytes in base64, to encrypt the credentials stored in its PostgreSQL database. Losing or overwriting the only copy means losing the credentials that it encrypted, so she excludes the key from the script and keeps a second copy.

The key is set through the environment only, as `CMA_STORE__CREDENTIALS_ENCRYPTION_KEY`. On Kubernetes, the Secret that holds the server's keys must have an entry with that name. The requirement holds even when the entry is empty, so the rebuilt Secret can't simply leave the entry out.